**Telling the mentor's activity apart from the helpers'**

A film-budgeting app colours its activity feed by who is working. Helper agents have names that the developer chose, but guidance from the stronger model needs a label too, and the developer is guessing from timing.

In Claude Managed Agents (beta), the advisor (the model that the primary thread consults mid-turn) has a fixed identity: `anthropic.advisor`. Every consultation thread carries that name. Match it against `agent_name` on thread lifecycle events such as `session.thread_created`, and against `from_agent_name` on the `agent.thread_message_received` event that delivers the advice.

An enabled `advisor` setting reserves the name. While it is enabled, placing an agent literally named `anthropic.advisor` in `subagents.predefined_agents` or `workflows.predefined_agents` is rejected with a 400 validation error. The advisor itself can't be listed in either place; it is configured only through `advisor` in the `multiagent` block. Advisor models aren't offered on Amazon Bedrock.